**Tracked changes from Claude for Legal in Claude for Word**

Tracked changes are the form in which the contract skills of Anthropic's claude-for-legal repository, such as `commercial-legal:review`, deliver their work in the Claude for Word sidebar. According to the repository's README, a reviewer accepts or rejects each change exactly as they would for a markup made by a person. The README also states that four features of the document are preserved: numbering, defined terms, cross-references and styles.